**Q: We want every GitHub pull request reviewed automatically with comments on the lines themselves. Is wiring up `claude ultrareview` the way to go?**

Code Review is the closer fit. It integrates directly with your repository and posts its findings as inline PR comments, with no CLI step involved. Claude Code's `claude ultrareview` subcommand works differently: you, a script, or a CI job run it from the CLI, and it prints the findings of a research-preview cloud review to stdout. Even with its `--post` flag (Claude Code v2.1.227 or later), it adds one plain comment from your GitHub account to a `github.com` pull request rather than inline comments.